**How to set up a lean Claude Code session**

These steps follow the advice in Lydia Hallie's article "Maximizing the value of your Claude Code sessions" (August 14, 2026).

1. **Inspect the starting context.** Before you type anything, the context (the tokens sent to the model) already contains the tool definitions, the system prompt, CLAUDE.md and whatever else loads at startup. Run `/context` in a fresh session to see it.

2. **Trim what you find.** Keep CLAUDE.md to specific instructions. Move workflow-specific ones into skills, which load only when used. Turn off any MCP server the session doesn't need with `/mcp`.

3. **Choose model and effort now.** Changing them is allowed at any time, but the start of a session, or right after `/clear`, is the cheap moment. The middle of a long conversation is the expensive one, because the prompt cache that makes re-sent history cheap gets discarded.

4. **Decide on fast mode at the start too.** It is part of the cache key, and switching it on later re-prefills the conversation at fast mode prices. Switching it off is free, cache-wise.

5. **Record your daily commands.** Put the two or three you run most in CLAUDE.md with quiet flags included, for example for a single test file:

```
npx vitest run <file> --reporter=dot
```

Hallie says this saves a turn and a few hundred lines of output in every later session.

6. **Attach files in your first message.** Writing `@utils.test.ts` makes Claude Code attach the file before sending, so no Read call is needed; merely naming it costs one. The file occupies the same room either way. Mention it once per conversation, since a repeat @-mention generally attaches a second copy.